A correlation table is the Zoom plugin's recommended tool for tying Zoom Phone recordings, call path/history and webhook events to one interaction. The plugin's phone reference says to key the table by your own internal interaction ID and to persist all call identifiers emitted at each lifecycle phase of a call. It warns against relying on a single identifier across all endpoints. The Zoom plugin is a partner-built Claude plugin in the anthropics/knowledge-work-plugins repository.